# Briefing: what a tech-debt report from the Engineering plugin contains

**Subject.** The `tech-debt` skill of the Engineering plugin, from Anthropic's anthropics/knowledge-work-plugins repository on GitHub.

**What the report is.** The skill directs Claude to deliver a prioritized list of technical debt, with estimated effort and a business justification for each item. A phased remediation plan accompanies the list, and the plan has to be workable alongside feature work.

**How the order is set.** Each item gets three scores between 1 and 5, for Impact, Risk and Effort. The skill then applies one formula:

```
Priority = (Impact + Risk) x (6 - Effort)
```

Impact and Risk are added together, so they carry equal weight. Effort acts through the multiplier, which shrinks as a fix gets harder.

**Two categories a report may include.**

- *Test debt* covers low coverage, flaky tests and missing integration tests. The skill states its risk in two words: "Regressions ship".
- *Documentation debt* covers missing runbooks, outdated READMEs and tribal knowledge. Its listed risk is "Onboarding pain".

**Illustration with made-up scores.** A team rates its flaky tests at Impact 4, Risk 4 and Effort 3, which gives (4 + 4) x (6 - 3) = 24. The same team rates an outdated README at Impact 2, Risk 2 and Effort 1, which gives (2 + 2) x (6 - 1) = 20. The flaky tests come first in the list and the README follows four points behind. The category of an item does not appear in the formula, so only the three scores determine the number.